A product launch needs copy, graphics and a readout of how it performed. A marketing team can get help with all three from Claude, provided two inputs are in place. The copy and the designs call for the brand guidelines and the approved wording, so that a campaign brief or a set of launch graphics comes out on brand. The results readout depends on connected channel tools, which let Claude look up the numbers for something like a results deck.